**Q: I'm testing my Agent Skill against a no-skill baseline. Should I track anything besides whether the output is right?**

Yes, track cost as well. When each eval run completes, record its token count and duration in a `timing.json` file for that run:

```json
{
  "total_tokens": 84852,
  "duration_ms": 23332
}
```

An eval run is one execution of a test prompt, either with the skill or without it (the baseline). Having both numbers for both configurations lets you compare how much time and how many tokens the skill consumes relative to the baseline. That changes how you judge a result: a skill that dramatically improves output quality but triples token usage is a different trade-off from a skill that is both better and cheaper.